**Q: Where does the commercial-legal setup save my practice profile? I have an older copy in a cache folder.**

The cold-start-interview skill in Anthropic's commercial-legal plugin writes the finished practice profile, the document describing your contracts team, to this config path, creating parent directories as needed:

```
~/.claude/plugins/config/claude-for-legal/commercial-legal/CLAUDE.md
```

Its section scaffold comes from the template at `${CLAUDE_PLUGIN_ROOT}/CLAUDE.md`. Your older copy is covered as well. If a CLAUDE.md exists at the old cache path below but not at the config path, the skill copies it forward to the config path before proceeding:

```
~/.claude/plugins/cache/claude-for-legal/commercial-legal/*/CLAUDE.md
```